A film festival's ticket-pass site is about to accept Claude logins, and many attendees already registered with a password last year. The developer worries that their purchase history will be stranded on old accounts while new empty ones appear.

Sign in with Claude (a Beta Service that can change) handles this after the lookup by `sub`, the ID token's per-app user identifier. If the `sub` is new, the back end searches for an account with the same email address, which keeps an attendee from getting a second account. That search needs the `email` scope, so the authorization request asks for `openid email`.

Next, the back end reads the ID token's `email_verified` claim. It has only two states: `true` or absent. The code should test for `true` and treat a missing claim as unverified, because the claim decides whether a matching account can be used without an extra login.